**Q: I've got five competitors in a table, and nobody can tell who's ahead of whom. Can Claude make one of those four-quadrant consulting charts from it?**

Yes, that is a two-by-two matrix, and Claude for PowerPoint can build it from your table. Tables are useful for reference but don't show relative positioning at a glance. Name the axes and ask Claude to plot the companies: "Turn this table into a two-by-two matrix with revenue scale on the x-axis and growth rate on the y-axis. Plot each company based on the data in the table." You can also add "Create icons for each company." Claude constructs the quadrant chart from native shapes and positioned labels, so you can reposition labels, adjust axes, or add a new company without rebuilding the visual.